**What deposition-prep loads and builds**

The deposition-prep skill in Anthropic's litigation-legal plugin gives Claude a short sequence of steps. Claude is told to load the case theory and key facts from the plugin's configuration file:

```
~/.claude/plugins/config/claude-for-legal/litigation-legal/CLAUDE.md
```

It then pulls documents from the eDiscovery platform that the witness authored or that mention the witness. From these inputs it builds an outline with four kinds of content: background, key documents, topics tied to the case theory, and impeachment material.